The support lead for a desktop webinar tool wants to know how the app should behave when signing in to Zoom goes wrong, so that her team has something useful to work from when a customer writes in. The partner-built Zoom plugin in Anthropic's knowledge-work-plugins repository addresses this in its authentication pattern for the Meeting SDK on Electron. After the Electron app sends the SDK JWT, a short-lived token from the backend, to the auth module, it waits for the auth callback, which reports the outcome. The guardrail for errors states: "Fail fast on auth callback errors and show actionable logs." When the callback reports an error, the app stops promptly and shows logs that someone can act on. It continues to joining or starting the meeting only after the callback reports success.